**I've always been annoyed by fill-in-the-blank sentences where the line is too short for a kid to write on. My understanding is that Claude's differentiation skill sizes blanks to fit the answer. Is that right?**

Yes. The `k12-lesson-differentiation` skill in anthropics/k12-teacher-skills describes a blank within a sentence as writing space for students and not as a placeholder. Claude is told to make it as long as the words that go there. For a single word that means about 2 inches, and for a phrase it means the rest of the line. Younger students get longer blanks. These rules apply to the printable Design pages, such as the tiered worksheets that students write on by hand.